`MessageCreateParams.builder()` in the Claude Java SDK can build a request for structured outputs, the feature that makes Claude answer in JSON matching a schema. Add `.outputConfig(...)` with a class literal, and `build()` hands back a `StructuredMessageCreateParams` parameterized by that class. From the class, the SDK derives the JSON schema and checks it on your machine. It does not rewrite the schema: a constraint that the API does not support is rejected.

```java
StructuredMessageCreateParams<ContactInfo> params = MessageCreateParams.builder()
    .model(Model.CLAUDE_OPUS_5_6)
    .maxTokens(1024)
    .addUserMessage("Extract the contact details: Ana Ruiz (ana@example.com) wants a Team plan demo.")
    .outputConfig(ContactInfo.class)
    .build();
```

`ContactInfo` here is your own class of public fields.